The **Platform Zero Data Retention terms** are what you accept when you offer zero data retention (ZDR) to your end customers on Claude Platform on AWS or on Claude Models on Google Cloud (Anthropic managed). Acceptance takes place in the Verification Portal on both platforms. This step is part of setting up user profiles on those platforms when ZDR for end customers is on offer.